Template changes at an online newspaper go live through an agent built on the Claude API. The agent asks the night editor for sign-off with an async tool, one whose result can appear much later in the conversation than its call. The developer's plan is to let Claude read the reply and decide whether to deploy.

On Claude Platform, the application's own code is the main safeguard for a risky step such as a deploy, refund or payment. While the sign-off call runs, text in another tool's output can look like its result, and Claude sometimes treats that text as real. Claude's reading of a tool result therefore shouldn't be what holds the deploy back. The function behind the deploy tool should look for the editor's approval in the newspaper's own records and refuse the call until it is there.